While drafting a configuration for a large retailer, a consultant wants to pull only a handful of members from the client's Anthropic organization to see what the data looks like. Later, the finished version should read everyone.

The argument he needs is `max_items`, an optional Number on the `anthropic_organization_users` data source. That data source, part of the Anthropic Terraform provider (public beta), returns an organization's users in its `items` list, and `max_items` sets the maximum number of items to fetch.

```hcl
data "anthropic_organization_users" "sample" {
  max_items = 5
}
```

For the finished version he can delete the line or write `max_items = 0`. If the argument is unset or 0, all items are fetched. A value of 0 therefore does not mean "fetch nothing"; it removes the cap, exactly as leaving the argument out does.